A junior administrator, sitting at an executive's Mac, wants to see what a cleanup would delete before anything is deleted. The `clear-addin-cache` scripts in Anthropic's claude-for-msft-365-install plugin, which remove one sideloaded (locally installed) Office add-in manifest, dry-run by default. With no arguments they list every registered add-in, so he can confirm the ID. Passing an ID performs a dry run, and nothing is removed without `--apply` on macOS or `-Apply` on Windows.

```bash
./scripts/clear-addin-cache.sh
./scripts/clear-addin-cache.sh --id <GUID>
./scripts/clear-addin-cache.sh ~/path/to/manifest.xml
./scripts/clear-addin-cache.sh --id <GUID> --apply
```

```powershell
.\scripts\clear-addin-cache.ps1
.\scripts\clear-addin-cache.ps1 -Id <GUID>
.\scripts\clear-addin-cache.ps1 -Id <GUID> -Apply
```

Passing the ID directly is preferred. The manifest path is an optional convenience that only reads the `<Id>` from the file.